**One agent, four stages: the guided demo**

Part 1 of the Agent SDK Workshop (anthropics/agent-sdk-workshop) teaches the Claude Agent SDK for Python by holding the agent and its task constant. The participant runs the same agent on the same job four times, in stages numbered 0 to 3, and flips a single switch in `config.py` between runs. Each switch, or toggle, corresponds to SDK primitives, meaning the building blocks that the SDK provides for constructing agents.

Stage 0 is the baseline. Every toggle is off, and the only primitive in play is `system_prompt`. An agent in this state can chat, but it has no tools and holds no state.

Stage 1 is reached by turning on `ENABLE_TOOLS`. The primitives behind it are `@tool` and `mcp_servers`, and together they let the agent look things up.

Stage 2 comes from `ENABLE_SUBAGENTS`. This toggle brings in `AgentDefinition` and the `Task` tool, which allow the agent to delegate work to specialists.

Stage 3 is controlled by `ENABLE_MEMORY`. It pairs `hooks` with a persistence tool, and the result is an agent that remembers across restarts.

| Stage | Toggle | Primitives | New ability |
|---|---|---|---|
| 0 | all off | `system_prompt` | chat only |
| 1 | `ENABLE_TOOLS` | `@tool`, `mcp_servers` | lookup |
| 2 | `ENABLE_SUBAGENTS` | `AgentDefinition`, `Task` tool | delegation |
| 3 | `ENABLE_MEMORY` | `hooks`, a persistence tool | memory across restarts |